Two uploads to `POST /v1/organizations/plugins/{plugin_id}/versions` in the Claude Enterprise Plugins API can end differently: one normally reaches members right after storage, while the other sits unserved until a person or script selects it as the served version. The immediate case carries a risk, since members can lose the plugin when content scanning is on. What separates them is the plugin's pin. Unpinned plugins normally serve uploads at once, and pinned plugins wait for an explicit choice.